A head of IT hopes a tool will simply tell him the right answer on the contested questions in an AI usage policy, then send the finished text to everyone.

The policy-starter skill, from the ai-governance-legal plugin in Anthropic's claude-for-legal repository, does neither. It produces a draft policy to bring to the decision-maker, whom it lists as the GC, managing partner, executive committee, board, head of IT or head of HR. It is not a finished policy to circulate. The skill states its limits plainly: it "does NOT finalize, distribute, publish, or even recommend a specific position on the hard calls. It produces a draft and surfaces the choices."

In practice the choices appear as `[review]` flags in the text. He may be one of the people who decides them, after running `/ai-governance-legal:policy-starter` and getting attorney review.